**`processWrapper` setting vs. `CLAUDE_CODE_PROCESS_WRAPPER`: which wins in Claude Code? And does either configure the VS Code extension's launcher?**

The variable wins. `CLAUDE_CODE_PROCESS_WRAPPER` and the `processWrapper` setting are equivalent ways to route the processes Claude Code starts from its own binary through a corporate launcher, and when both are present the environment variable takes precedence. Their version requirements differ slightly: the setting needs Claude Code v2.1.210 or later, while the variable works from v2.1.208. The variable goes in the `env` block of user or managed settings and is ignored on Windows.

The VS Code extension is a separate matter. It configures its own launcher through its `claudeProcessWrapper` setting, so set that one for the extension.